`TOOL_CATALOG` is the Python dict at the bottom of `tool_library.py`, the shared tool library in Anthropic's agent-sdk-workshop. Each key is a tool category name. Each value is a two-item tuple: the category's server, created with the Agent SDK's `create_sdk_mcp_server()`, and a list of the full names of that category's tools.

```python
TOOL_CATALOG = {
    ...
    "notifications": (
        notifications_server,
        ["mcp__notifications__send_slack_message"],
    ),
}
```